An astronomy app explains the night sky through the Claude API, and its author suspects that trimming the opening instructions would speed it up. He wants the idea tried without being asked to confirm every file.

```
/claude-api latency-optimize try a shorter prompt for sky summaries
```

With `/claude-api latency-optimize`, a request for changes is already a yes to edit. An idea to try, "make it faster" and "find what you can" all allow edits to the working tree with no further question. That yes stops at editing: spending money and committing each need their own.

The edits are left uncommitted and are made one change at a time, or each as its own patch, so that he can revert any one alone. The shorter prompt counts as a proposal until it has been measured.